The 3-statement-model skill in Anthropic's anthropics/financial-services repository has its own formatting rules for margin rows. Margin % rows are indented, set in italics and shown to 1 decimal place. Trends are handled differently by direction: a positive trend gets no special formatting, or at most a subtle green, and a negative trend is flagged for review in subtle yellow. When a margin is below the peer average, the guidance is to consider highlighting it for discussion.